A biology lecturer with a packed lecture hall keeps falling behind on feedback. By the time he answers students, they have moved on to the next unit. He asks whether an instructor in a similar position has found a fix.

Anthropic's case study on Praxis AI describes one at Clemson University. A bioinformatics professor there struggled to provide timely feedback to his 125 students. He implemented a digital twin, a virtual teaching assistant that Praxis creates using Claude in Amazon Bedrock to give students personalized, round-the-clock support. After that, according to the case study, student engagement soared and average grades rose significantly. The case study gives no exact figures for the change in that class.